**Q: The cloudflared container in the Claude Platform MCP tunnel Compose file points at localhost:8080. Isn't that a bug? The proxy is a different container.**

It's intentional. `cloudflared` joins the network namespace of the `mcp-proxy` service, so `localhost:8080` inside it reaches the proxy. These lines of the service definition show how:

```yaml
cloudflared:
  command: tunnel --no-autoupdate run --url http://localhost:8080
  environment:
    - TUNNEL_TOKEN
  network_mode: "service:mcp-proxy"
```

The `network_mode` setting is what shares the namespace, so keep it alongside that URL. The service also reads the tunnel token from the `TUNNEL_TOKEN` environment variable. This is the reference Docker Compose deployment for MCP tunnels, which are in research preview on Claude Platform.